Half the engineers at a ferry-ticketing company build with Gradle and half with Maven, and they have stalled over which tool to use for a Java experiment that has Claude write delay notices. Neither side has to switch. The Claude API quickstart for the Anthropic Java SDK supports both: a Gradle project uses a build file named `build.gradle.kts`, and a Maven project uses `pom.xml`.

Only one of the two tools is needed, and it must be on the `PATH`. The machine also needs a JDK of version 25 or later, whichever tool the team picks, so a developer on an older JDK upgrades first. Once the build file and `QuickStart.java` are in place, each tool has its own run command:

```bash
# Gradle
gradle run

# Maven
mvn compile exec:java -Dexec.mainClass=QuickStart
```